**Q: A coworker told me that giving the reason for a rule works better than just shouting the rule in capitals. She used bullet points as her example. Is she right?**

She is, according to Anthropic's article "Best practices for prompt engineering for 2026." It says that explaining why something matters helps a model understand your goals and deliver more targeted responses, particularly newer models that can reason about underlying objectives. The article rates "NEVER use bullet points" as less effective than saying that you prefer natural paragraphs because you find flowing prose easier to read and more conversational. The benefit, as Anthropic explains it, is that a model which understands the reasoning behind the rule can make better decisions about related formatting choices.